Confidence at scale is the aim when refining a Claude Code modernization workflow: nearly all changes should satisfy the certificate (the agreed conditions for correctness), and reviewers should feel comfortable merging them under the promotion policy that sets how much human review each change gets. To get there, a team that finds a problem in the output fixes the workflow that generated it instead of patching individual changes. This advice appears in Step 5 of Anthropic's September 2026 guide to AI-driven code modernization.